Devon, a freelance web developer, has accepted his first SAPUI5 contract. He has to set up a new project, confirm that it is put together correctly, look up how the framework's interfaces work, and learn the conventions that experienced developers follow. He would like to handle these chores while working with Claude.

The UI5 plugin for Claude, listed in the Claude marketplace, matches each of these needs. According to its listing, the plugin creates UI5 projects and validates them, which covers Devon's setup and his check of the result. It accesses API documentation for his lookups. It runs the UI5 linter, a tool that checks code for problems. It also retrieves development guidelines and best practices for UI5 development, which addresses his question about conventions.

The plugin is meant for both SAPUI5 and OpenUI5 work. Devon can find it, along with its install option, at claude.com/marketplace/plugins/ui5.